**Troubleshooting async tools on the Claude Messages API**

Async tools let an application reply to a slow custom tool call with a running result (`status: "running"` on the `tool_result`) and send a late result, meaning a further `tool_result` for the same call, afterward. Claude pauses by calling the wait tool. These entries cover common setup failures.

**A 400 error appears once the wait tool, a running result or a late result is in the request.** Two causes are worth checking. The model may be older than Claude Opus 4.8 and so lack the feature. On the Claude API, read `capabilities.async_tools.supported` for that model from the Models API to settle the question in code. Alternatively, the organization may have HIPAA readiness enabled, in which case async tools aren't available whichever model is named.

**The conversation shows `Error: Tool 'wait' not found`.** The SDK's tool runner answered the wait call with its unknown-tool error. The runner has no async tool support, and its tool functions can't produce a running result. Replace it with your own loop that calls the Messages API directly.

**The SDK has no type for `status` or for the wait tool.** The installed version is probably too old. The latest SDK release includes both types.

**Long-running jobs were stopped seconds after the API became overloaded.** The client was likely on the default of 2 retries. Those run out quickly, the loop ends, and its `finally` block shuts down whatever was still running. Configure more retries, such as `max_retries=10`.